**How large is a conversation after it has been compacted?**

A developer using threshold compaction on the Claude API (in beta, enabled with a `compact_20260112` edit) may want to know the effective size of a prompt whose older turns were replaced by a summary. That check can be made without causing another summary to be written. Send the messages, including any `compaction` blocks that hold earlier summaries, to the token counting endpoint at `/v1/messages/count_tokens`. Existing blocks are taken into account in the count, and no fresh compaction is triggered by the call.